An agent pause, applied before the upgrade, is what keeps a session stopped when self-hosted Claude Managed Agents moves on from 0.14.0. It's needed because sessions that were paused one at a time in 0.14.0 can run again afterward. The pause is broader than the one that it replaces: it stops every session of that agent, including the ones that you hadn't paused.